**Decision guide: which team's eval answers your question?**

In "How to evaluate new models: four best practices from six teams," Anthropic examined a trading firm, a hedge fund, a consultancy, and three software companies that test new models on their own work. The six are Optiver, Rogo, Deloitte, Walleye Capital, Factory, and Box. Several of their evals map onto decisions a team may face.

**If you are deciding where people must stay involved,** look at Walleye Capital. The hedge fund's evals help it see which parts of the workflow a model can be relied on for and which still need closer human involvement.

**If you are deciding what to improve around the model,** Walleye is again the example. Its evals help determine how the instructions, tools, and harness should get better.

**If you are deciding whether a new model lets you lower effort,** meaning the setting for how much a model reasons before answering, three teams have relevant results. Optiver, Deloitte, and Factory each saw a new model at a lower setting match or beat an earlier one at a higher setting.

**If you already test your own staff,** consider Optiver's method. Among other evals, the global trading firm uses its trading intern exam, 88 questions on market mechanics, derivatives pricing, and risk and hedging. Every model took the whole exam without tools, five times per effort level from low to extra-high. Claude Opus 5.5 scored 75.7% at medium effort and Claude Opus 5 scored 75.0% at extra-high, with Claude Opus 5.5 producing 53% fewer output tokens, about half the reasoning budget.